An admin whose tooling already calls Retrieve API Key might expect to copy a teammate's key value out of the response. That does not work, because the Claude Platform Admin API's key endpoints show just a partly hidden hint in place of any secret. Anyone who needs a working credential for the Claude API has to make a new Developer API key instead. The place for that is the Claude Console's API keys page, `platform.claude.com/keys/api-keys`.